A line cook has just added a plugin to Claude that promises alarms on his phone, and he is unsure what has to happen before it works. He also has a Mac at home and wonders whether it counts for anything.

His plugin is Superclock, from the Claude marketplace, and it includes a setup skill named `superclock-onboarding`. Setup has two steps in order: connect Superclock, then check that a device is signed in. That device is an iPhone, or, for timers, a Mac, so his Mac can satisfy the check where timers are concerned. The skill is used when a person first connects Superclock or asks what it can do, which means his first connection and his opening question both call for it.